Designers, product managers, marketers, and researchers are the four roles named as the intended users of one Claude marketplace plugin. What they share, in the listing's words, is a need for real customer understanding "at AI speed." The plugin making that claim about its audience is UserTesting, which brings test creation, test launch, and customer insights into an AI workflow.